**Pre-launch checklist: context limits for a Claude API application**

Work through these items before release. "Context window" means the text that the model can reference, including its own output.

- [ ] **Requests are sized in advance.** The token counting API estimates how many tokens your messages will use before they go to Claude. Call it wherever input length depends on users or documents.

- [ ] **Oversized input has a handler.** If the input by itself is bigger than the window, expect a 400 `invalid_request_error` with the message "prompt is too long". No model is exempt.

- [ ] **The tight-fit case is understood for your model.** Here the input fits, but adding `max_tokens` pushes the total over the window. Claude 4.5 models and newer accept the request. Earlier models reject it with a validation error by default.

- [ ] **A header decision is recorded for pre-4.5 models.** Sending the `model-context-window-exceeded-2025-08-26` beta header opts those models in to the newer handling: the request is accepted, and it ends with `stop_reason: "model_context_window_exceeded"` if generation reaches the limit. Claude 4.5 models and newer do this without the header.

- [ ] **Response handling reads `stop_reason`.** An accepted request can still end at the window limit.

- [ ] **Multi-session agents can resume quickly.** If the agent's work spans sessions, check that its state artifacts (the saved material that a new session starts from) allow fast context recovery. The memory tool's multisession pattern walks through one concrete design.